**Q: Where do I tell the Claude Code GitHub Action what to do, and is an instruction mandatory?**

Every input is a key under `with:` in the `anthropics/claude-code-action` step. Instructions go in `prompt`, which accepts either plain text or a skill invocation such as `/skill-name`. It's optional: leave it out, and Claude responds to the trigger phrase instead, which is `@claude` by default. A second optional input, `claude_args`, hands CLI arguments to Claude Code.

```yaml
- uses: anthropics/claude-code-action@v1
  with:
    anthropic_api_key: ${{ secrets.ANTHROPIC_API_KEY }}
    prompt: "Generate a summary of yesterday's commits and open issues in ${{ github.repository }}"
    claude_args: |
      --model claude-opus-5-5
      --allowedTools "mcp__github__list_commits,mcp__github__list_issues"
```

Here `claude_args` picks the model and allows two GitHub MCP tools.